# Worked example: a customer counters on a make-to-order quote

The quote-build skill in Anthropic's Claude for Manufacturing plugin prices make-to-order jobs, and Step 9 of its workflow, the negotiation loop, covers what happens when the customer pushes back. Suppose a quote priced to PN-4471-B Rev 2 has gone out, and the buyer asks for a lower price on the same part and quantity.

**First, the quote stays one quote.** The skill tells Claude to revise the existing document in place and keep a change record of what moved and why. It reasons that a plant which treats each counter as a fresh quote ends up with four versions in circulation and no record of what was conceded.

**Second, the lines are recalculated.** Claude is to re-derive the affected lines instead of patching the total. The inputs come from the operation record, a stored record kept with the quote whose fields are defined in `reference/hours-ladder.md`. That record exists so that a counter re-prices without reopening anything, and so that the estimate can one day be compared with the job's actuals. A price counter never reopens CAD.

**Third, the concession is named.** Here the scope is unchanged and the price dropped, so Claude is told to say that margin moved.

**Fourth, the estimator releases it.** The revised quote is drafted, shown with its cost basis and sent by a person. This release is the fourth gate of Chain 1, the plugin's quoting sequence, at step 11. Approval of the first version does not carry over to the second.

Had the buyer sent a new drawing revision, the case would be different. A new revision is not a counter, and the job goes back to step 7 of the `rfq-to-quote` skill.